**Q: Is Claude Code's auto mode still a research preview limited to certain plans?**

No. An update from Anthropic dated July 10, 2026 states that auto mode is generally available in Claude Code for all users. The research preview label belongs to the launch period: when Anthropic introduced auto mode on March 24, 2026, it was a preview on the Team plan, with Enterprise and API users due to follow within days. Auto mode is the permissions mode in which Claude makes permission decisions on the user's behalf while safeguards monitor actions before they run, and as of that July update it is open to everyone using Claude Code.